# Glossary: Type-System Terms for Java Developers Using the Claude API

These entries describe the Anthropic Java SDK (`com.anthropic:anthropic-java`), which requires Java 8 or later.

**Params class.** The object that describes a request. Each one is passed to its corresponding client method, as `MessageCreateParams` is passed to `client.messages().create(...)`. Builder methods such as `maxTokens(1024L)`, `addUserMessage("Hello, Claude")`, and `model(Model.CLAUDE_OPUS_5_6)` populate it.

**Response class.** The Java type into which the SDK deserializes the API's reply. For `client.messages().create(...)`, it is `Message`.

**`build()`.** The final call on a builder. By default it throws an `IllegalStateException` if a required body parameter or property was never set.

**`JsonMissing`.** A class in `com.anthropic.core`. Passing `JsonMissing.of()` to a required parameter's builder method forces that parameter out of the request. Only some required parameters can be dropped like this.

**Union.** A type that represents one of several alternatives. Unions lack both a builder and `toBuilder()`, so instances come from static methods such as `ContentBlockParam.ofText()`.

**`JsonValue`.** A JSON value held in a Java object, also in `com.anthropic.core`. The most straightforward way to make one is `from(...)`, which accepts primitives like `null`, `true`, `42`, and `"Hello World!"`, as well as collections nested to any depth:

```java
JsonValue array = JsonValue.from(List.of("Hello", "World"));   // ["Hello", "World"]
JsonValue object = JsonValue.from(Map.of("a", 1, "b", 2));     // { "a": 1, "b": 2 }
JsonValue nested = JsonValue.from(
    Map.of("a", List.of(1, 2), "b", List.of(3, 4)));           // { "a": [1, 2], "b": [3, 4] }
```